**Q: With Dispatch gone, is there any way to message Claude from my phone and still have it work with files on my laptop?**

Yes, the new version of Claude projects can do that if you have it. It's in beta and rolling out gradually, so it may not have reached your account. Start a project to continue the work you did in Dispatch, the retired Claude Cowork feature. You can message Claude from your phone, and Claude can work with files on your computer as long as the computer is awake and connected. To give it your files, connect a folder on the computer, then ask Claude to run a thread there. Expect differences, since projects don't match Dispatch feature for feature.